# Lab exercise: predict what Claude Opus 4.5 returns

A prefill is developer-written `assistant` text placed last in a Messages API request's `messages`. Claude 4.5 and earlier models continue it, unless the model is retired on the platform in use. Start from this Python SDK request to Claude Opus 4.5, which is deprecated on Anthropic-operated platforms, and predict each outcome before reading the answer.

```python
import anthropic

message = anthropic.Anthropic().messages.create(
    model="claude-opus-4-5-20251101",
    max_tokens=1,
    messages=[
        {
            "role": "user",
            "content": "What is Latin for ant? (A) Apoidea, (B) Rhopalocera, (C) Formicidae",
        },
        {"role": "assistant", "content": "The answer is ("},
    ],
)
```

**1. Send it unchanged. What is `text`?** It is `C`. The prefill stops at the open parenthesis, so the letter comes first, and the response omits the words you supplied. Concatenate the two strings yourself to get `The answer is (C`. The `stop_reason` is `max_tokens` because the one-token limit ended the reply. Any longer answer needs a higher limit.

**2. Change the prefill to `"The answer is "`.** The API returns a 400 error, because the prefill now ends with a space. The error's `message` names the cause.

**3. Add `output_config.format`.** This also returns a 400 error. Structured outputs can't share a request with a prefill on Claude 4.5 and earlier models.

**4. Set `thinking.type` to `enabled`.** The prefill triggers no error here. The API treats extended thinking as off, and `content` contains no `thinking` block.

**5. Append another `user` message after the `assistant` message.** The `assistant` text stops being a prefill, since only the final entry in `messages` qualifies. It becomes an earlier turn, and you lose the control over the reply's opening that lets a prefill fix a format or skip a preamble.